Every morning, a developer at a tile importer checks on an old Amazon S3 bucket. The company's Claude-based catalog helper no longer uses it, and he is waiting for Anthropic to finish with it unprompted.

The bucket is customer-owned storage for Enterprise Frontier Safeguards (EFS, in beta), and it shows as **Draining**, meaning that a workspace used it once and none does now. Waiting doesn't change that status. Anthropic's use of the bucket ends when he deletes its storage destination, a step that can't be undone.

Not every organization may take that step. Claude Platform on AWS blocks it once a workspace has used the destination. Claude Platform permits it for an Amazon S3 bucket only when Anthropic's records show use for internal tools alone. If the importer is blocked, the developer should speak with the Anthropic account team before taking away Anthropic's access.